**Our nightly job hits Claude's `usage_report/messages` and `cost_report` endpoints, and I need to slice the data more ways than it gives me. Am I on the wrong API now?**

You're on the older one. `/v1/organizations/usage_report/messages` and `/v1/organizations/cost_report` together form the Usage and Cost API, which is legacy but supported for Claude Console organizations, so your job is calling supported endpoints.

For more ways to slice the data, look at the Usage and Cost Analytics API. It reports usage and cost with more grouping and filtering dimensions, and it is the API that new integrations should use. Note that it is in beta. Anthropic provides a guide, "Migrate from the Usage and Cost API", for moving an existing integration like yours.